**Finding people through the Jira Cloud REST API**

Given a name or an email, search for the person with `GET /rest/api/3/user/search`, passing `query` and `maxResults`. When the `accountId` (Jira Cloud's user identifier) is already known, `GET /rest/api/3/user` fetches that one user. A list of everyone comes from the plural path, `GET /rest/api/3/users/search`, which pages with `startAt` and `maxResults`. For a sanity check that shows which user is authenticated, the `jira-api` skill of Anthropic's Jira plugin (anthropics/claude-tag-plugins) points to `GET /rest/api/3/myself`.